**Q: What's a "Transcript" in Enterprise Frontier Safeguards, and why can't our reviewers find one for the requests we batched?**

In Enterprise Frontier Safeguards (EFS, in beta), a Transcript is the readable copy of a prompt and its response. Requests sent through Claude's Batch API don't have one. With no Transcript, your team can't review batch requests.

This limit applies to organizations that can use the Batch API in an EFS workspace, which some can't. Batches also aren't eligible for Zero Data Retention. You can avoid batching by sending each request individually through the Messages API.